Keep your own copy of any document you send to the Claude Files API, because user-uploaded files cannot be fetched back from it. They can be referenced in messages, listed and deleted, but downloading is limited to files that the code execution tool or skills created. For those generated files, the Python SDK (0.124.0 or later) provides `client.files.download(file_id)`. The Files API is unavailable on Amazon Bedrock and Google Vertex AI.

```python
import anthropic

client = anthropic.Anthropic()

# ID of a file created by the code execution tool or a skill
generated = client.files.download("file_011CNha8iCJcU1wXNR6q4V8w")
print(generated.text())
```